A developer at a travel startup has been wiring up one Claude capability at a time, and each version of her trip planner does half the job: it can look things up, or it can act on them. On Claude Platform, the Anthropic-provided tools are designed to work together, so she can declare several in the same `tools` array of a Claude API request.

The usual approach pairs tools that cover complementary stages of a workflow. One tool gathers or discovers, and another processes or acts. For example, web search finds information and code execution computes over it:

```json
{
  "tools": [
    { "type": "web_search_20260209", "name": "web_search" },
    { "type": "code_execution_20260521", "name": "code_execution" }
  ]
}
```

Common pairings, such as search with fetch or text editor with bash, are starting points and not prescriptions. She can mix them to fit the trip planner's task.